# Troubleshooting `confirm` in the TypeScript browser toolset

These entries cover the beta browser toolset in the Anthropic TypeScript SDK. A member is one browser action that Claude can call, and `confirm` is the constructor option that holds your approval function.

**The constructor raises a configuration error after you enable a member.** `javascript_exec` and `file_upload` ship switched off, and neither can be enabled without a `confirm` callable. Pass one beside `configs`. Here `MyBrowser` is your driver class, which must implement both members, and `backend`, `confirm`, and `urlPolicy` are values you define:

```typescript
const browser = new MyBrowser(backend, {
  configs: { javascript_exec: { enabled: true }, file_upload: { enabled: true } },
  confirm,
  urlPolicy
});
```

**The error is gone, but every call is refused.** Look for `confirm: null`. That value avoids the configuration error, and the SDK responds by refusing calls to any member, including ordinary ones such as `left_click`. Replace it with a function.

**Uploads are refused although `confirm` approves them.** The options above lack a `filePolicy`, which `file_upload` needs too. Without it, the SDK refuses each upload that gives a path or a document ID.

**The person is prompted for every click.** The SDK runs `confirm` before each call that is about to execute, not just the two gated members. Return `true` early when `ctx.member` is a member that needs no review. The opposite symptom, no prompts at all, is what a toolset with no `confirm` does.

**Script ran in a page while `javascript_exec` was off.** A `navigate` call to a `javascript:` URL executes script in the current page. To `confirm` it is only a `navigate`, so a function that asks about just the two gated members lets it through. Make the driver refuse `javascript:` URLs. A URL policy that rejects them does so before `confirm` runs.